**`BetaOrganizationWebhookEndpoint`**

`BetaOrganizationWebhookEndpoint` is the Claude API object that represents an organization webhook endpoint. Such an endpoint belongs to the organization itself rather than to one of the organization's workspaces. The Update Organization Webhook Endpoint operation, `POST /v1/organizations/webhooks/{webhook_endpoint_id}`, returns this object. Organization webhook endpoints are a beta feature that Anthropic turns on for each organization, and they are not offered to organizations with HIPAA readiness enabled. Requests must carry `anthropic-beta: webhooks-2026-10-07`.